A cloud administrator is asked how long it would take to add an AI model to a project that already runs on the company's existing provider. He wants an example of a team that benefited from staying on familiar ground.

AES, a global energy company, was already using Google Cloud when it built its Claude-powered safety audit solution, and Anthropic's case study says this familiarity accelerated development and deployment. Dr. Marwan Sherri, Data Scientist at AES, explained the mechanics: "We're very familiar with Google Cloud. To launch anything through Google Cloud, we need an API call integration so we can integrate the tool inside Google Cloud with the project-based configuration to solve related issues like permission levels or the service account." In other words, AES connected the tool through an API call and handled permissions and the service account within its project configuration.